The organization-wide form of List chats, the Compliance API request that omits `user_ids[]`, lacks two options for Claude Enterprise organizations. It does not support backward pagination with `before_id`, and it does not offer the `project_ids[]` filter. Paging in this form runs forward with `after_id`. Both missing options are available only in the user-filtered form, where the request names specific users.